Size limits on the **Plugins** card in Claude for Government depend on what is uploaded. A skill or a single plugin package can be up to 10 MB. A marketplace archive, meaning a file that holds several plugins, can be up to 15 MB. A separate limit covers uncompressed content: each plugin package can hold up to 50 MB, and that applies equally to a package uploaded alone and to one inside a marketplace archive.